**Why a Claude connector has to allow two kinds of callback**

People reach the same remote MCP server from a browser, a phone, the desktop app, Cowork, or Claude Code, and after OAuth sign-in they don't all return to the same address. Users of the hosted apps come back through one unchanging callback URL. Claude Code users come back through a loopback address instead. This return address is the OAuth redirect URI, and since Claude picks it by surface, the authorization server behind the connector must be configured for the fixed form and the loopback form together.